`includeGitInstructions` is the Claude Code setting that can remove the built-in commit and PR (pull request) instructions from Claude's context. A similarly named key, `includeCoAuthoredBy`, is deprecated; `attribution` should be used in its place to hide or change commit and PR attribution. Both `includeGitInstructions` and `includeCoAuthoredBy` have a scope of any settings file, which covers user, project, local, and managed settings.